The assistant at a uniform supplier wrote down "size small" for a customer who said medium, and now its suggestions are off. Ravi, the engineer on call, is tempted to wipe everything the agent knows about that customer and start over. That is unnecessary with Claude Managed Agents. Whatever the agent writes into a memory store, the persistent files mounted under `/mnt/memory/`, is a regular memory document that the application can read, edit or delete through the API.

Ravi fixes the wrong file with `client.beta.memory_stores.memories.update(...)` in the Anthropic Python SDK. To find it first, he can call `client.beta.memory_stores.memories.list(store.id, view="full")`, where `store` is that customer's memory store and `view="full"` includes file content. Memory stores belong to the Claude Managed Agents public beta, so the API may change before general availability.